`/telegram:access group add <group id>` enables one Telegram group for the Telegram plugin for Claude Code, where groups are off by default and opted in individually. `/telegram:access group rm <group id>` disables a group. Under the default `requireMention: true`, the bot responds only when @mentioned or replied to. The `--no-mention` flag processes every message and also requires disabling Telegram's privacy mode, while `--allow id1,id2` restricts which members can trigger the bot.

```
/telegram:access group add -1001654782309
/telegram:access group add -1001654782309 --no-mention
/telegram:access group add -1001654782309 --allow 412587349,628194073
/telegram:access group rm -1001654782309
```